**Describe it first, or do it first**

A scientist who already knows what a recurring job should look like can describe it to Claude before any work happens. Another scientist may prefer to carry out the job and afterwards ask Claude to capture what was done as instructions. Both routes end in a skill, the written instructions Claude opens for matching jobs. Claude Academy's AI Fluency for Scientists (beta) course presents these as the two ways of making a Claude skill.